**Fetching the rows of a Notion database**

Rows in a Notion database come back from the API as page objects, and they are requested from a data source, which is what holds a database's schema and rows. The request body may contain `filter`, `sorts`, `start_cursor` and `page_size`, none of them required, and the URL may carry `?filter_properties=PROPERTY_ID` more than once. In the notion plugin's notion-api reference (anthropics/claude-tag-plugins, Notion version 2025-09-03), the endpoint for this job is `POST /data_sources/{id}/query`.